How many tokens does the Claude API add to a Claude Sonnet request that supplies a tool? With `tool_choice` at `auto` or `none`, it adds 285 on Sonnet 5.6, 286 on Sonnet 5.5, 354 on Sonnet 5, 497 on Sonnet 4.6, 496 on Sonnet 4.5 and 313 on Sonnet 4. With `any` or `tool`, it adds 474 on Sonnet 5, 589 on Sonnet 4.6, 588 on Sonnet 4.5 and 315 on Sonnet 4; Sonnet 5.6 and 5.5 have no listed figure. Sonnet 4.5 and Sonnet 4 are retired outside certain cloud platforms. The added text is the tool use system prompt.